**Stepping through a server's pagination in the MCP Inspector**

To examine how an MCP server paginates, you can have the MCP Inspector web client stop after the first page of every list. A **Load next page** control then fetches more, and an *N pages loaded* status keeps count. Try it against `test-servers/configs/pagination-http.json`, a fixture whose 12 tools, resources and prompts are split into three pages each. The switch is **Fetch Lists One Page at a Time** in Server Settings; leaving it off merges all pages automatically on connect.